Tom manages legal operations for a small commercial team. He has found a matter-intake tool written by another practitioner and wants it in his environment, but he wants to know what checks it passes first. In the legal-builder-hub plugin from Anthropic's anthropics/claude-for-legal repository, a community skill is installed from a registry (a GitHub source of such skills) with this command:

```
/legal-builder-hub:skill-installer
```

The skill Tom picks is license-gated and allowlist-checked before it runs. The allowlist is an admin-controlled file, `~/.claude/plugins/config/claude-for-legal/legal-builder-hub/allowlist.yaml`, covering registries, publishers and MCP connectors. According to the plugin's README, installed community skills run with the user's access to client data, matter files and the team's playbook, so the hub treats every install as a trust decision.